**When Claude Code doesn't read a plugin manifest's `version`**

A plugin's version can differ from the string in its manifest because of where its marketplace lives. In one setup Claude Code leaves the manifest's `version` field unread and uses a value kept by the host, so that recorded value is the one that identifies the plugin's version. This setup is a marketplace hosted on claude.ai, and the version that counts is the one claude.ai records for the plugin.